What should an application send when it has no rows to return because the query broke? A description of the failure can be delivered to the script that Claude is running, which is then able to deal with it in code:

```json
{
  "role": "user",
  "content": [
    {
      "type": "tool_result",
      "tool_use_id": "toolu_def456",
      "content": "Error: Query timeout - table lock exceeded 30 seconds"
    }
  ]
}
```

In the Claude API's programmatic tool calling, where tools are invoked from a code execution container (`code_execution_20260120` or later), the place for that message is the `content` of the `tool_result`.